Each endpoint payload should be checked against the current Zoom Phone API docs, and call history fields should pass through migration-safe normalizers, when building on Zoom's sample CRM app. The sample is meant to serve as a guide to architecture, not as the canonical contract for the API. This advice comes from the partner-built Zoom plugin for Claude, in the anthropics/knowledge-work-plugins repository, whose phone skill reviewed CRM-Sample and found drift issues in it, as recorded in `crm-sample-validation.md`.